# Why curl reaches the gateway when Claude Code doesn't

A curl request is a common test of an LLM gateway, the proxy an organization places between Claude Code and the model provider. A passing test doesn't guarantee a working session, because Claude Code differs from curl in three respects.

The first is where the credential comes from. In an interactive session, an `env` block in a project's `.claude/settings.json` or `.claude/settings.local.json` takes effect only after the first-run wizard and the trust prompt. A gateway token stored there leaves the CLI with no credential of its own, so Claude Code asks for a login. `ANTHROPIC_AUTH_TOKEN` belongs somewhere read before first-run setup: a shell export, the `env` block in `~/.claude/settings.json`, or managed settings. For a gateway that reads the `x-api-key` header, add the `apiKeyHelper` setting, which names a command that produces the key, to `~/.claude/settings.json` or managed settings instead.

The second is the request body. Claude Code prompts carry XML-style tags and source code, which match cross-site-scripting body rules that a short curl test never triggers. A web application firewall or reverse proxy in front of the gateway then answers `403` with an HTML body such as `403 Forbidden`, and the gateway's logs show no request. The remedy is to exempt the gateway's `/v1/messages` path from request-body inspection. The rule involved is `CrossSiteScripting_Body` on AWS WAF, or the equivalent OWASP CRS body rules on nginx with ModSecurity.

The third is certificate trust. When Claude Code's runtime doesn't trust the certificate authority that curl uses, as is common behind corporate TLS-inspection proxies, it reports errors such as `SSL certificate verification failed` or `Self-signed certificate detected`. Setting `NODE_EXTRA_CA_CERTS` to the CA bundle path resolves this.